"Our Pledge" opens the Code of Conduct of the GitHub repository anthropics/claude-code-playground. In it, members, contributors and leaders pledge to make participation in the community a harassment-free experience for everyone, regardless of age, body size, visible or invisible disability, ethnicity, sex characteristics, gender identity and expression, level of experience, education, socio-economic status, nationality, personal appearance, race, caste, color, religion, or sexual identity and orientation. A second commitment follows: to act and interact in ways that contribute to an open, welcoming, diverse, inclusive and healthy community.